**A brochure shared on Monday is gone on Tuesday**

On Monday a developer hands an agent a PDF brochure by link. On Tuesday an organization admin disallows linked media, and the agent keeps working without the brochure, although it arrived earlier. The admin reverses the decision on Wednesday, yet the brochure remains absent until the developer includes it in a fresh message. This is how a Claude Managed Agents session treats images and PDFs with a `url` source under the Claude Console setting **Allow images and PDFs by URL**.